**Q: I've used `HookMatcher` in the Python Agent SDK. How do I write the same registration in TypeScript?**

In the TypeScript Claude Agent SDK, you write each matcher as a plain object and put the `hooks` field in the `options` passed to `query()`. You then iterate over the messages with `for await`.

```typescript
import { query, HookCallback } from "@anthropic-ai/claude-agent-sdk";

const myCallback: HookCallback = async (input, toolUseID, { signal }) => {
  return {};
};

for await (const message of query({
  prompt: "Your prompt",
  options: {
    hooks: {
      PreToolUse: [{ matcher: "Bash", hooks: [myCallback] }]
    }
  }
})) {
  console.log(message);
}
```

The key `PreToolUse` is the event, which fires on a tool call request. The `matcher` value `"Bash"` filters by tool name, and the inner `hooks` array lists the callbacks to run. An empty returned object makes no decision, so normal permissions apply.